**Q: My app needs to sign up a batch of people for a Zoom webinar and change who's on the panel. Do I need a separate registration permission for that?**

A: The webinar write scopes already cover both jobs. In the classic OAuth scopes reference of the partner-built Zoom plugin (Anthropic's knowledge-work-plugins repository), `webinar:write` and `webinar:write:admin` each list five registration APIs: Add a webinar registrant, Delete a webinar registrant, Update registrant's status, Perform batch registration and Update registration questions. Each also lists three panelist APIs: Add panelists, Remove a panelist and Remove all panelists. The difference between the scopes is in their descriptions: "View and manage your webinars" for `webinar:write`, and "View and manage all user Webinars" for the admin form.